**How claude.ai Research cost is reported by project**

A claude.ai Research run has its cost only partly attributed in Usage and Cost Analytics API reports by project and project tag, which are in beta. Part of each run's cost appears in a row with no project ID, and that row has no tag value either. The messages of the chat itself still count under the chat's project.